Omar buys stock and maintains the product feed for a toy retailer heading into its busy season. He worries about two things: items selling out before he reorders, and products that Google has flagged or disapproved in his feed.

Each worry has a command in the Windsor.ai for E-commerce plugin for Claude. For the shelves, he runs:

```
/low-stock
```

The result is a list of products running low on stock, with days of stock left at the current sales rate. That figure rests on the current rate, which Omar should keep in mind if he expects sales to speed up. For the feed, he runs:

```
/merchant-center-issues
```

It lists Google Merchant Center products with errors or disapprovals, grouped by issue, with the fix for each.